# Reading the fine print of a Claude cost measurement

A measured saving answers a narrower question than its headline suggests. Four of Anthropic's 2026 measurements show how to find that question.

**What was exercised?** Tool search keeps tool definitions marked `defer_loading` behind a search tool rather than loading them all. On a 20-issue triage job on Claude Sonnet 5 (August 19, 2026), it saved 45% at 502 tools. Yet no run called a catalog tool or the tool search tool, since the agent's own two always-loaded tools took every call. The figure is the price of carrying unused definitions.

**Did behavior change?** That same day, a public GitHub MCP server was attached to Claude Sonnet 5 through the MCP connector. Deferring its toolset lowered a run from $0.70 to $0.56, or 20%, and each arm answered 17, 16 and 16 issues correctly. The arms worked differently, though. Loaded runs called `issue_read` 3 or 4 times each, whereas deferred runs called none of the server's tools, and the requests included no tool search tool.

**Two settings, or two prices?** Claude Managed Agents applies prompt caching itself. Anthropic's caching factor there came from re-pricing recorded tokens: Claude Haiku 5.5's October 7 run would have cost 1.7 times as much with every input token at the uncached input price, against caching with each session priced by itself. The requests were the same in both totals.

**Were the settings equal?** In the October Managed Agents comparison of Haiku models, Anthropic sent no thinking setting or output limit, so the service's per-model settings applied. Claude Haiku 5.5, at effort `medium`, used thinking in 59% of requests, against 22% for Claude Haiku 4.5. That compares the models as served.